Priya manages releases for a small web agency, and every morning she pastes tickets from a hosted issue tracker into Claude Code. The tracker's help page offers an MCP server (Model Context Protocol, an open standard for connecting AI tools to other systems), but it lists only an `https://` address and an API key header.

An address means the server is remote, so Priya adds it over HTTP and passes the key with `--header`:

```bash
claude mcp add --transport http example https://mcp.example.com/mcp \
  --header "X-API-Key: your-key-here"
```

If the help page said the endpoint uses SSE (Server-Sent Events, a deprecated transport), she would follow the SSE setup. On Claude Code v2.1.265 or later the same command works, because Claude Code tries HTTP first and switches to SSE when the server doesn't accept it. On an earlier version she would pass `--transport sse`.